**Assessing an AI system before deployment**

In-house counsel who must document an AI system need to gather facts about it, analyze its risks, classify it under every regulatory regime in scope, compare it with company policy, and recommend a course with conditions attached. That sequence makes up an AI impact assessment, abbreviated AIA. Anthropic packages it as a skill named `aia-generation`, part of the ai-governance-legal plugin in the anthropics/claude-for-legal repository on GitHub, where a lawyer still reviews, verifies and decides.